**Four misconceptions about external products and Legacy ZDR**

The application for Enterprise Frontier Safeguards (EFS, in beta) can also grant a data retention exemption. With it, an organization that already has Legacy zero data retention (Legacy ZDR) can use supported Covered Models, the models that require data retention, under Legacy ZDR. Teams with external users often misread its scope.

*"Our users can't prompt Claude, so the exemption covers our app."* It doesn't. A promptable offering is a product whose outside users prompt the model and get open-ended responses, but any product for people outside the company counts as **Customer use**, promptable or not, and falls outside the exemption.

*"External products have no path to Covered Models under Legacy ZDR."* Two routes exist. After approval, the Verification Portal offers separate terms once an organization is set to **Customer use**; a company with a promptable offering gives that access only to eligible customers. A company with no promptable offering at all can instead ask its account team or Anthropic support for the same access without the terms.

*"We can label things now and fix them later."* The **Customer use** setting that the product's organization gets in Finish setup can't be undone by the company itself, so the route has to be chosen first. Similarly, linking a cloud account in the application can bring a question about internal use or customer use, and revising that answer can take a support request.

*"The application won't ask about our product."* It asks whether outsiders use a product built on Claude, whether they can prompt the model, and for a link with a short description. It also asks for the IDs of other Claude organizations, AWS accounts, Google Cloud projects (by project number) and Azure subscriptions that use Claude.